The 3-statement-model skill's SEC filings reference, in Anthropic's anthropics/financial-services repository, maps the Consolidated Statements of Cash Flows to model lines. Net income maps to Net Income and Depreciation and amortization to D&A. Changes in accounts receivable, inventories and accounts payable become ΔAR, ΔInventory and ΔAP. Capital expenditures becomes CapEx, Proceeds from issuance of common stock becomes Equity Issuance, Proceeds from or Repayments of debt becomes Debt activity, and Dividends paid becomes Dividends.